During code review on a call-center coaching product, the same question keeps returning: should this Claude API call be a shell command or part of the service? The tech lead wants a test that reviewers can apply quickly.

How often the call runs settles most cases. Work that happens once per deploy, or ad hoc when someone needs to look at something, goes to the Anthropic CLI (`ant`). Typical examples are `ant apply`, `list`, `retrieve`, `archive` and the `--debug` flag.

Work that repeats on every task or every turn goes to the SDK, inside application code. The typical calls there are `sessions.create()`, `events.stream()` and `events.send()`.

So syncing the coaching agent's definition at release time is an `ant apply` step, while opening a session for each recorded call is `sessions.create()` in the service. Both routes reach the same API.